`releaseChannel` is an enum key in Claude Desktop's managed configuration, available since version 3.1623.0, that decides how quickly devices take new releases. It accepts two values. With `stable`, the default and the behavior when the key is unset, devices take each release as it rolls out. With `staggered`, they update less often, usually on Thursdays, and typically run 7 to 14 days behind `stable`. Devices on `staggered` receive features and fixes later, and that delay includes security fixes. The key has no effect on Linux or Microsoft Store installs.